**The three kinds of cookies on Anthropic's websites**

A cookie is a small piece of data that a website stores in a visitor's browser. Anthropic sorts the cookies used on its websites, which include anthropic.com and claude.ai, into three categories: necessary, analytics and marketing. The categories differ in what they are for and in whether the Services depend on them.

*Necessary cookies* supply the basic functionality of Anthropic's Services. Authentication, security and site preferences all belong here, and the site preferences include the cookie opt-out preference itself. This is the one category that a visitor cannot refuse.

*Analytics cookies* are not required for delivering the Services. Their role is to enhance how the Services perform, for example by analyzing website traffic or performance, or by helping Anthropic understand how people interact with the website or the Services.

*Marketing cookies* are not required for delivering the Services either. They help Anthropic market its Services more effectively to users who may be interested, in the judgment of Anthropic, its service providers and its business partners. They also contribute aggregated reporting, and they let Anthropic know when marketing content has been shown to a given person.

Anthropic publishes a table for each category, giving every cookie's name, purpose, domain, first-party or third-party origin and lifespan. Those tables may be updated from time to time, so an entry can change. For a fuller account of how and why cookies are used, Anthropic directs readers to its Cookie Policy.